Ife is building his first Model Context Protocol (MCP) server, a weather lookup. He has read the specification, an extension's notes and the documentation of a host application, and each seems to tell him something different about which field should carry his tool's output. He suspects he has misread one of them.

The conflict may well be real. The MCP Core Primitives Working Group calls this the "tool result shape" problem. The result contract mixes two things, format and audience, and spreads them across `content`, `structuredContent`, `outputSchema` and audience annotations. On top of that, specifications, extensions and host documentation give conflicting guidance on how results are handled. In the group's charter of 2026-11-11, the problem statement was tracked in pull request core-primitives-wg#2 (https://github.com/modelcontextprotocol/core-primitives-wg/pull/2), which is where Ife can compare his experience with the group's description.